Drift between verified design and running software disappears when one artifact is both proved and executed, according to a July 2026 claude.com article about Datadog. In Datadog's design that single artifact is a specification written by an agent, which produces no application code. A kernel reads the specification, puts it through four layers of analysis and then deploys the system it describes. That kernel is Temper.